**`json.loads` fails on each `partial_json` from Claude. What am I doing wrong?**

*I call it on every tool delta as it lands. Constant decode errors.*

Each fragment is only a slice of JSON. For a `tool_use` block in a Messages API stream, `input_json_delta` events deliver the `input` field as partial JSON strings, a design that supports maximum granularity:

```sse
event: content_block_delta
data: {"type": "content_block_delta","index": 1,"delta": {"type": "input_json_delta","partial_json": "{\"location\": \"San Fra"}}
```

`{"location": "San Fra` isn't a complete document. Accumulate the strings for that block and parse once `content_block_stop` is received. The final `tool_use.input` is always an object. One exception applies under Resumable Messages, which are in beta: if `content_block_stop` has `incomplete: true`, the block isn't part of the final `content`, so don't parse its tool input.